**MCP apps and `build-mcp-app`**

MCP apps extend a Model Context Protocol (MCP) server with interactive UI widgets that render inline in chat, for example forms, searchable pickers, charts and live dashboards. In the `mcp-server-dev` plugin, the `build-mcp-app` skill adds these widgets. The entry skill, `build-mcp-server`, hands off to it when the flat-form constraints of elicitation, MCP's means of collecting structured input from a user, don't fit.